**Reply to an engineering manager: how to spend the cost-reduction sprint**

Hi Dana,

You asked what the team should try on our Claude agent, and whether splitting work across two models is worth a look. My suggestion is to sort the requests by need first, because Claude Platform has a different control for each one.

- Spend less at the same quality: prompt caching.
- Accept less intelligence for faster, cheaper answers from the model we already run: effort.
- Reconsider which model we run: model choice.
- Limit in dollars what one Claude Managed Agents session can spend: a session budget.

For the third item, price alone is not the test. Whoever owns it should compare capability, speed and cost across the Claude model family, using Anthropic's guide "Choosing the right model" at platform.claude.com/docs/en/about-claude/models/choosing-a-model.

For hands-on practice, Anthropic publishes a cost optimization cookbook for the Claude API. It is a notebook that we can run, and it brings in the levers from Anthropic's cost and intelligence guide singly, never all at once. I would like our sprint tickets to follow that rhythm, with one lever each.

On the two-model idea, Anthropic measured a second model in two shapes, called the advisor and the orchestrator, and describes these levers as narrower than caching. Its webinar "Building on the Claude Platform" is a walkthrough of both patterns: anthropic.com/webinars/building-on-the-claude-platform-claude-fable-5-and-model-orchestration-patterns. I suggest we watch it together in the second week, once caching is on and the effort and model comparisons are done.

Tomás